**Tool reference: the Padlet connector for Claude, grouped by task**

The Padlet connector lets Claude work with padlets, the collaborative boards on the Padlet platform. The groups below pair capabilities from its Claude marketplace listing with tool names from the same listing. They cover a selection of the tools.

**Boards and posts.** Users can create padlets and arrange them with sections, layouts, wallpapers, and appearance settings. Posts can be added, edited, arranged, pinned, and sorted, and connections between posts can be drawn on Freeform boards. Related tools are `create_padlet`, `create_posts`, and `create_post_connection`.

**Understanding content.** Board content can be read, searched, and summarized. That includes AI analysis of attachments in four forms: images, videos, audio, and documents. The list includes `analyze_post_attachments`.

**Timing.** A board can be frozen or unfrozen on demand, and automations such as timed freezes can be scheduled. The tools here include `freeze_padlet`, `create_automation`, and `delete_automations`.

**Discussion.** Comments are served by `add_comment_to_post` and `delete_comment`.

**Library administration.** For admins of school and team libraries, the tools include:

```
bulk_invite_library_members
add_library_approved_domain
create_library_saml_connection
get_library_oauth_settings
get_library_content_safety
get_library_attachment_type_settings
get_library_invite_links
```

**Other tools.** The list also contains `create_padlet_arcade_activity`, `get_current_user_info`, and `delete_custom_fields`. Deleting comments, automations, or custom fields is irreversible, and the assistant confirms with the user before such operations.